**Why a home screen message becomes a task**

A user of Claude Desktop on third-party platforms (3P) types a message on the home screen, sends it, and lands in a task (a conversation with more tools than a chat) without having been asked to choose between chat and task. Shell commands are missing from such tasks when the device lacks Claude's virtual machine. This is the behavior when Unified Claude is on.